**`external_user_details` and `programs` on a user profile**

`external_user_details` and `programs` are two nested objects on the user profile in the example response of the Claude API's `GET /v1/user_profiles`. The first contains `account_status`, `country`, `email_hash`, `entity_type`, `name_hash`, `onboarded_at` and `reference_id`. The second contains `efs` and `cyber`, and `cyber` in turn holds `requirements`, `status` and `tiers`.

```json
{
  "external_user_details": {
    "account_status": "active",
    "country": "US",
    "email_hash": null,
    "entity_type": "business",
    "name_hash": null,
    "onboarded_at": "2024-11-02T08:15:00Z",
    "reference_id": "user_12345"
  },
  "programs": {
    "cyber": {
      "requirements": null,
      "status": "active",
      "tiers": {}
    },
    "efs": null
  }
}
```